Two tables appear in the output template of the `/research-synthesis` skill in Anthropic's Design plugin (repository anthropics/knowledge-work-plugins). "Insights → Opportunities" pairs what was learned with what could be done and rates both Impact and Effort as High/Med/Low:

```markdown
| Insight | Opportunity | Impact | Effort |
|---|---|---|---|
| [What we learned] | [What we could do] | High/Med/Low | High/Med/Low |
```

"User Segments Identified" gives each segment a size as a rough percentage:

```markdown
| Segment | Characteristics | Needs | Size |
|---|---|---|---|
| [Name] | [Description] | [Key needs] | [Rough %] |
```